An account called "Digital Assets - Bitcoin" in a crypto organization's chart of accounts is evidence that inventory is tracked per asset, which matches the `by_asset` cost basis mode on Tres Finance. A name built around a wallet, like "Wallet 21 - Digital Assets", points instead to per-wallet tracking and backs up `by_wallet` mode. Reading inventory account names this way is the cross-check that the TRES Finance plugin's `tres-erp-rule-suggestions` skill asks Claude to make when settling the inventory strategy.